# Design note: reporting uncertain outcomes in Claude Code 2.1.326

An action can end without clear success or clear failure. Four improvements in Claude Code 2.1.326 (November 16, 2026) dealt with such cases by saying what was and was not known.

**An MCP call that was cut off.** In cloud sessions, an MCP tool call can go through the session's proxy. When such a call was cut off after it had been sent, the release had the error tell Claude that the outcome is unknown. The condition matters: the request had already left, so a lost answer does not show that the tool did nothing.

**A logout the server did not confirm.** In the terminal, `/logout` and `claude auth logout` were changed to retry revoking the login. If the server still gave no confirmation, the commands said where to revoke it.

**A check that may not have happened.** A PreToolUse hook answers a tool call. When one exited with code 127, the improved error said that its check may not have run. The same release improved how a hook's `updatedInput` rewrite is kept when several hooks answer one call, so that the rewrite ran in more cases.

**A watch that saw nothing.** A Monitor watch runs a command and reports events. If a watch expired with no events and its command had written to stderr, Claude was told so, along with which file holds the output. Both conditions apply: no events, and something written to stderr.

Two of these changes informed Claude (the MCP error and Monitor), and the logout change gave the person at the terminal a next step.